A read-only credential in a Claude Tag Bundle is one that the Claude Tag API can read but can't update or delete. One cause is a setting that the API itself doesn't have. Examples are a limit on HTTP methods, another port, and extra JSON Web Token (JWT) claims. People change such a credential in claude.ai. The API is a beta feature available only to Claude Enterprise organizations.